`anthropic_beta_telemetry_destination` is a resource in the Anthropic Terraform provider, which is in public beta. It manages an OpenTelemetry destination. A destination consists of an OTLP/HTTP endpoint, the request headers sent with every delivery to that endpoint, the settings for what the exported spans contain, and the set of workspaces it covers. Each destination belongs to an organization. A workspace's spans go to every enabled destination that covers that workspace.